A hobbyist game developer wants three things back after Claude's layout changed: a chat from two months ago, an artifact he made, and a conversation he held inside a project.

In the new look for Claude on the web and Claude Desktop (beta, rolling out gradually on Free, Pro, Max, and Ultra plans), the first two are in Library, the sidebar entry that holds chats and artifacts organized by day. Older chats are listed there. For artifacts, the path is Library > Type > Artifacts > All types.

The third takes a different route. To find a chat that belongs to a project, he opens the project itself. Projects, also in the sidebar, lists all of his projects.